Where Python passes `limit=10` as a keyword argument to a Claude Admin API call, Java assembles a parameter object first: start a builder, set the field, and finish with `build()`. For listing the members of an Anthropic organization, the class is `UserListParams`. A developer looking for it, or for the builder of another Admin API operation, finds it under `com.anthropic.models.beta.organization.*` in Java SDK releases from August 26, 2026 on.

```java
var params = UserListParams.builder().limit(10).build();
```